**An invisible message can still be misplaced**

It is tempting to assume that a system message the model no longer receives can sit anywhere in `messages`. The Claude Messages API validates its position regardless. If a second user message is appended straight after a one-turn note, before any assistant reply, the request gets a 400 error even though that user message would have cleared the note. The valid order is note, `assistant` turn, then `user` message. Cleared or not, turn-scoped system messages (`clear_at: "next_user_message"`, beta header `mid-conversation-system-clear-at-2026-08-21`) follow the placement rules of any content-carrying system message.